**Q: Am I right that Anthropic's clinical trial protocol template gives stopping the study intervention and a participant leaving the study separate headings?**

Yes. Section 7 of `FDA-Clinical-Protocol-Template.md`, the template in the clinical-trial-protocol skill of the anthropics/healthcare GitHub repository, is titled Study Intervention Discontinuation and Participant Discontinuation/Withdrawal. It contains three subsections:

- 7.1 Discontinuation of Study Intervention
- 7.2 Participant Discontinuation/Withdrawal from the Study
- 7.3 Lost to Follow-Up

In this template, "study intervention" refers to the drug, biologic or device being studied. Discontinuing that intervention goes under 7.1, a participant's discontinuation or withdrawal from the study goes under 7.2, and loss to follow-up has its own heading at 7.3.